**Q: New admin here. One of our projects in Claude Desktop has several folders attached, but chats can read only some of them. Could our configuration be causing that?**

Check whether your managed configuration sets `allowedWorkspaceFolders`, the key that holds a list of allowed folders. Claude Desktop v2.19675.1, released on 2026-10-05, extended it: when the key was set, it also limited which of a project's folders a chat could read, allowing only those inside a listed folder.

On v2.19675.1 or later, a project folder that lies outside every listed folder is therefore not readable from a chat. Compare the unreadable folders with your list. This limit applies only when `allowedWorkspaceFolders` is set.